Luis is trialling a model-based migration check on his repository without letting it block anyone. He assumed a trial would be free, yet usage credits are going down, including on a day when most attempts produced nothing.

His check is a custom classifier in Claude Approvals (public beta, Team and Enterprise plans): a question defined in `.claude/classifiers/<name>/` and named in rules as `repo/<name>`. Every run of a custom classifier is billed by tokens to the organization's usage credits. That includes runs in observe mode (`mode: observe` in the policy), runs where the rule lists the classifier under `advisory`, and runs that end with no answer.

Failures can multiply the charge. After an error, Approvals can start the run again by itself, more than once, and each of those runs is billed as well.